# Design note: syncing service account roles across Claude API workspaces

**Goal.** A tool keeps a list of service accounts, each with the workspaces and roles it should have, and applies that list through the Claude API.

**Choice of route.** Two endpoints create the same membership. `POST /workspaces/{workspace_id}/service_accounts` is addressed from the workspace, and `POST /v1/organizations/service_accounts/{service_account_id}/workspaces` (Add Workspace To Service Account) is its mirror, addressed from the service account. Because the tool iterates over service accounts, it uses the second one, authenticated with an OAuth access token that has the `org:admin` scope.

**One call for adding and updating.** If the service account is already an explicit member of the workspace, Add Workspace To Service Account replaces its `workspace_role` with the supplied value. The tool can therefore send the desired role without first checking for a membership. A wrong role in the list will overwrite a correct one in the same way.

**Implicit membership.** When no explicit membership exists, every service account has an implicit membership in the default workspace. The `ServiceAccountWorkspaceMember` object marks it with `implicit: true`. Its role is `workspace_user` and it cannot be removed, so the tool does not treat it as something to clean up.

**Archived entries.** Archived workspaces produce HTTP 400, and archived service accounts are rejected because they cannot be added. The tool drops both from its list.

**Logging.** Each returned object includes `created_by_actor_id`, the tagged ID (`user_...` or `svac_...`) of the actor who created the membership. The tool logs it and tolerates null.